An engineer at a logistics firm maintains a long system prompt that has grown by accretion. It tells the model to check with the user before doing nearly anything, to hand every task to a helper agent, and to consider prior answers settled. She wants a second look at which lines deserve to stay.

Running `/claude-api prompt-audit` in Claude Code gives her that look, and version 2.1.335 improved what it catches. The audit now flags broad ask-first rules, always-delegate instructions, and "treat earlier answers as done" lines, which are the three patterns in her prompt.

The same release made it keep stop-early guidance that the model needs. If her prompt has a line about stopping early that the model needs, the audit leaves that line in place.